`read:claude_tag` and `write:claude_tag` are the scopes that an Enterprise Admin API key needs for Claude Tag Bundle credentials: the first to read them, the second to make changes. The key goes in `ANTHROPIC_API_KEY`. On top of the general prerequisites of the Claude Tag API (beta, Claude Enterprise only), you also need the Bundle's ID, which starts with `capp_`. Finally, attach the Bundle to every Slack channel or workspace where Claude should use its credentials.